**Q: Claude Desktop on 3P rejected the Claude Code version our launcher runs. Where do I find out which version it wants?**

Read the details of the card itself. When a corporate launcher (your organization's program for starting Claude Code) runs a version that starts but isn't accepted, Claude Desktop on 3P stops that process and shows `Your organization's launcher started a different Claude Code version`. The details of that card name the Claude Code version or versions that Claude Desktop accepts.

Compare them with the version your launcher runs for the Code session. Also check that the launcher runs the engine at the path Claude Desktop passes instead of another copy of Claude Code, because that is what the launcher contract asks for.